Priya maintains a small payments library and has a dozen failing tests after a refactor. She knows exactly what "done" looks like, which is every test passing, and she wants the coding agent in her terminal to keep going until it gets there.

Claude Code has a command for this, called `/goal`. It takes a completion condition, meaning a statement of what must be true for the work to count as finished, such as all tests passing. Once the goal is set, Claude keeps looping across turns until that condition is true.

In her Claude Code session, Priya would type:

```
/goal the tests pass
```

Her case fits the command because her finish line can be stated as a condition. Claude continues working turn after turn until the tests pass and the condition is met.